**After downgrading self-hosted Claude Managed Agents to 0.18.0, the access rules we configured on the newer release still get enforced, correct?**

Two kinds don't. Releases 0.18.0 and earlier ignore an environment's own list of hosts, and they ignore any changes you made to what a role may do. These limits need a change outside the deployment's values or Compose files. Enforce them in your firewall or your identity provider. For example, if one environment has its own short list of hosts, the old release disregards that list, so a firewall rule has to supply the restriction. Include this work in any rollback whose target is 0.18.0 or older.